A recipe-planning app sends its Claude calls through an agent framework and a company gateway. A developer wants the newest Opus model and plans to change one string in a configuration file.

Moving Messages API code to Claude Opus 5.6 starts with the same steps from any earlier model. First, confirm that the platform you call actually offers Claude Opus 5.6. Next, update the model ID to `claude-opus-5-6`. Then update any SDK, framework, or gateway that has to recognize that ID.

For the recipe app, the framework and the gateway both get checked along with the configuration string, since each sits between the application and the model. The ID change is also only the beginning: requests that work on the current model can return a 400 error on Claude Opus 5.6 if nothing else in them changes.